**The denied `kms:` event and what it records**

The denied `kms:` event in CloudTrail is the evidence to find when attaching a customer-managed encryption key (CMEK) on Claude Platform on AWS still fails after you've checked the known causes. Look in the AWS account that holds the key. The event shows the calling principal, and for cryptographic calls it also shows the encryption context. Correct the cause, then click **Save** again.